**Q: Is there a last pass for missing citations before the S&P Global earnings preview gets finalized?**

Yes. The earnings-preview-single skill, in the partner-built S&P Global plugin of Anthropic's financial-services repository, tells Claude to run a completeness check before finalizing the report. Claude scans every number in the body and fixes four kinds of gap:

- A number in the body that is not wrapped in `<a href="#ref-N" class="data-ref">`, the link to its appendix row.
- An appendix row whose Source & Derivation entry is a bare label such as "S&P Capital IQ" with no function call detail.
- A calculated value whose formula lacks hyperlinked components.
- A claim sourced from a Kensho search that lacks a source URL.